**Does the ID field in a Managed Agents tool confirmation change name with the kind of tool? I'd guess MCP and custom tools each get their own.**

The name stays the same. A `user.tool_confirmation` event in Claude Managed Agents (beta `managed-agents-2026-04-01`) always uses `tool_use_id`, and its value is the `id` of the event that paused, whether that was `agent.tool_use`, `agent.mcp_tool_use` or `agent.custom_tool_use`:

```json
{ "type": "user.tool_confirmation", "tool_use_id": "sevt_abc123", "result": "deny" }
```

The similar-looking `custom_tool_use_id` belongs to a different event, `user.custom_tool_result`, which returns the output of a custom tool that your client ran. For a paused custom tool call you therefore use `tool_use_id` to answer `allow` or `deny`, and `custom_tool_use_id` later, when you report the result of an allowed call.